A `SendMessage` result in Claude Code that begins `Not sent` means Claude's message stayed on your machine. This happens when the target, a cloud session or a session on another machine, is listed as `can't receive cross-session messages`. A delayed arrival is a different case: the send succeeds, and the text reaches the other session once its machine reconnects. That delay applies to an other-machine session that the listing shows as `offline`.